**Q: I'm brand new to Claude on Vertex AI. Is it text only, or can I show it a picture and ask about it?**

You can show it pictures. Claude's vision capabilities let you include images in the messages you send, and Claude analyzes them together with your text. The Claude Academy course on Claude with Google Cloud's Vertex AI lists four kinds of requests: describing what an image contains, comparing multiple images, counting objects, and performing complex visual analysis tasks. A single message might carry two photos and ask how they differ, or carry one satellite image and ask for a structured assessment of the property. On Vertex AI the image travels as base64-encoded data in an image block next to your text. Simple prompts often give poor results even with clear images, so write detailed instructions.